**Q: When did Google Drive or GitHub get connected for our Claude org? Which events?**

Query the Compliance API's `GET /v1/compliance/activities` with the integration activity types. Google Drive uses `claude_gdrive_integration_created`, `claude_gdrive_integration_deleted` and `claude_gdrive_integration_updated`. GitHub uses `claude_github_integration_created`, `claude_github_integration_deleted` and `claude_github_integration_updated`. The suffixes mean the same for both services. A "created" record says that the integration was enabled for the organization, a "deleted" record says that it was disabled for the organization, and an "updated" record says that its configuration changed. To find when each one was turned on:

```
GET /v1/compliance/activities?activity_types[]=claude_gdrive_integration_created&activity_types[]=claude_github_integration_created
```